Prompt scoring is the key benefit of a prompt evaluation workflow for Claude: it yields an objective measurement of how a prompt performs. With scores available, a developer can do three things. Different prompt versions can be compared numerically, the version with the best score can be the one put to use, and iteration can continue in search of even better approaches. A v1 scoring 7.66 and a v2 scoring 8.7 is one such comparison.